**Calling Archive Service Account with curl**

Archive Service Account in the Claude API is called with an empty-body POST, where `$SERVICE_ACCOUNT_ID` holds the ID of the service account to archive:

```bash
curl https://api.anthropic.com/v1/organizations/service_accounts/$SERVICE_ACCOUNT_ID/archive \
    -X POST \
    -H 'Content-Length: 0' \
    -H 'anthropic-version: 2026-10-21' \
    -H "Authorization: Bearer $ANTHROPIC_API_KEY"
```

Despite its name, the `$ANTHROPIC_API_KEY` variable must contain an OAuth access token with the `org:admin` scope. An Admin API key in that position is not accepted.